Control Plane, a plugin on the Claude marketplace, can extend an app in three ways that its listing names together. It can give the app a custom domain, it can let the app autoscale, and it can add a database. Five databases are named as choices: PostgreSQL, MySQL, MariaDB, MongoDB, and Redis.